Pulling a rate-limit report, sending an invite, changing a member, adding someone to a workspace or managing an API key all have endpoints in Anthropic's organization-management interface, but none of them is available on Claude Platform on AWS. What remains is a short list: workspace endpoints, customer-managed encryption key (CMEK) external-key endpoints, telemetry destination endpoints, and usage and cost analytics (beta). That is the whole of the Admin API on that platform.